Grace is setting up Claude for Government for a water authority. The identity engineer who will configure login has never had an account, so his name returns nothing when she searches for him on the Admins page. Single sign-on isn't connected yet.

In this situation, Grace can still make him a tenant administrator, someone with access to the tenant admin portal. Until single sign-on is connected, Claude for Government lets a tenant administrator add a person who has no account. She types his address under **Not in the search? Add by email address** and clicks **Add tenant admin**. The address has to be at a verified domain. Grace then asks him to request an emailed sign-in link so that he can get in.